Claude Managed Agents supports concurrent use of a single memory store, the place where agents' memories are kept. Multiple agents can work against the same store at the same time without overwriting each other. Anthropic lists this among the properties of the built-in memory layer, alongside the ability to share stores across agents.